**What should I do with `authorization_check_unavailable`? It came back while I was creating a workspace with our EFS bucket already set, and I'm worried a half-made workspace is lying around.**

No workspace was created. Read the `Retry-After` header, wait that number of seconds, and send the same Create Workspace request again.

For Enterprise Frontier Safeguards (EFS, in beta), six error codes mean that an Admin API Create Workspace request with a customer-owned bucket attached created nothing: `approval_required`, `baa_confirmation_required`, `human_review_on_with_external_storage`, `transcripts_storage_required`, `authorization_check_unavailable` and `grant_required`. The first four mean the same as they do on a request that attaches a bucket to an existing workspace. The code `workspace_created_incomplete` is different: with that one the workspace exists, so don't send the request again.